A roughly flat net result on a mixed workload can hide two opposing effects. In Anthropic's tests of the Claude API's advisor tool (beta), Opus executors (version unspecified) gained roughly 7 to 10 percentage points in pass rate on tasks where they had consulted the advisor model too little. They also consulted it needlessly where the first action required no planning. The cause of both was a close variant of the Opus checkpoint system prompt.